A gardening advice service on the Claude API still gets a refusal on a pest control question, although it has asked the API to try another model in such cases. The developer has run out of ideas and is drafting a message to support.

The feature involved is server-side fallback, a beta (header `server-side-fallback-2026-07-01`) that retries a refused request on another model. A support request about it should include two things: the request ID and the response's `stop_details`.

Before sending, the developer can check the likely causes by reading `stop_details` and `usage.iterations`. A `fallback_message` entry means that a fallback model ran and declined too, and the request should be rephrased. If `recommended_model` names a model, that model was rate limited or overloaded. When these checks don't explain the refusal, the request ID and `stop_details` go into the message.